An infrastructure administrator operates Claude Code's self-hosted runner on a set of Linux machines. The GitHub CLI is not installed on them, yet sessions on those machines need to call GitHub's API, and he asks whether installing the CLI is the only route.

Claude Code 2.1.287 added a built-in `gh api` to the self-hosted runner, which can cover his case. Several conditions come with it. The built-in command is REST only. It is for sessions that use Anthropic-managed git. It applies on macOS and Linux machines where the GitHub CLI is not installed. His Linux machines meet the platform condition, so he needs to confirm that the sessions use Anthropic-managed git and that the calls they make are REST calls.